Halfway through describing a database migration aloud in VS Code, a backend developer sees this message appear:

```
Dictation error: The microphone stopped sending audio
```

He worries about two things: that his explanation is lost, or that half an instruction has already gone to Claude and will be acted on.

Neither happened. He is using voice dictation in the Claude Code VS Code extension, which transcribes speech into the prompt box and requires a claude.ai account. When the extension shows this error, the words it had already recognized stay in the prompt box, and they aren't sent. He can read over what was captured before doing anything else. To try again, he clicks the microphone button and speaks the rest of his request.